Claude's inline visuals, the diagrams, charts and interactive pieces it builds inside a chat answer, can appear in two ways. Claude produces one on its own when a visual would help the explanation. A user can also request one directly, for example by writing "Help me understand with a well crafted, interactive, dynamic visualization."